Claude Code sometimes asks a Python Agent SDK app about a tool call in place of the safety check of auto mode, the permission mode in which a model classifier reviews actions. The app should put the context's `decision_reason` text in front of a person and state that the call went unchecked by auto mode. Allowing it with `PermissionResultAllow` applies to that single call, and returned `updated_permissions` are discarded. From SDK version 0.2.194, a `True` value in `ToolPermissionContext.auto_mode_unchecked` marks this case.

```python
if context.auto_mode_unchecked:
    print("Auto mode didn't check this call:", context.decision_reason)
```